**Q: Quick one: what do I add to a Claude `web_fetch` tool definition to get plain fetching on `web_fetch_20260309`?**

Add `"allowed_callers": ["direct"]` to the tool in your Messages API request:

```json
{
  "type": "web_fetch_20260309",
  "name": "web_fetch",
  "allowed_callers": ["direct"]
}
```

That setting switches off dynamic filtering, the feature (available with Claude 4.6 and later models and Claude Mythos Preview) in which Claude writes and runs code to filter fetched content before it reaches the context window. The setting also matters for data handling. Dynamic filtering is what makes `web_fetch_20260209` and newer versions ineligible by default for two zero data retention (ZDR) arrangements, Legacy ZDR and EFS ZDR. Web fetch as a tool is ZDR eligible, with restrictions for Covered Models.